**I don't pass any beta names to `client.beta.skills`, so I'm already off the `skills-2025-10-02` Skills beta, right?**

Not necessarily, because it depends on your Anthropic SDK release. Earlier releases attach the `skills-2025-10-02` header to Skills API calls made through `client.beta.skills` on their own, even when your code supplies no beta names. On those releases you still receive the beta response shapes.

Staying on `client.beta.skills` (C#, Go: `client.Beta.Skills`; Java, Rust: `client.beta().skills()`; PHP: `$client->beta->skills`) counts as migrated only on releases that have stopped sending the header. Those begin at Python 1.2.0, TypeScript 0.122.0, Go 1.68.0, Java 2.59.0, PHP 0.45.0, Ruby 1.67.0, and C# 12.44.0. The standard migration step is to call the non-beta namespace, `client.skills`, instead.